Admin API requests that remove access on Claude Platform deserve an individual success check, because one that fails leaves the access in place. Removing a workspace member with the Python SDK is an example:

```python
client = anthropic.Anthropic()

removed_member = client.organization.workspaces.members.remove(
    "user_01WxYzAbCdEfGhJkMnPqRsTu", workspace_id="wrkspc_01JwQvzr7rXLA5AGx3HKfFUJ"
)

print(f"user_id: {removed_member.user_id}")
```

If this call doesn't succeed, the user remains a member of that workspace. Confirm the outcome of every such request rather than assuming it.